SEP-2577, the Model Context Protocol (MCP) proposal created 2026-04-14 to deprecate Roots, Sampling and Logging, placed a MUST-level requirement on later specification releases. Every MCP specification version released within one year of the deprecating version's release had to keep including all three features, marked as deprecated. The one-year clock was tied to the release of the version that first deprecated them, which the proposal planned for June 2026.